**The one-feature rule for multisession work with the memory tool**

The key rule in the multisession development pattern of Claude's memory tool, the Claude API tool for files that persist between sessions, has two halves. First, the agent works on a single feature at a time. Second, it marks that feature complete only after end-to-end verification confirms that it works. Writing the code does not meet that bar. Following both halves keeps the progress log, the memory file recording what is done and what comes next, accurate from one session to another.